Suppose you copied your terminal's environment variables into a chat and notice that a Claude Code messaging token was among them. Closing Claude Code is not a dependable fix: background sessions can outlive the exit, and the leaked value may continue to work. The step that revokes it is a restart of the machine where Claude Code runs. The value in question is `CLAUDE_CODE_MESSAGING_TOKEN`, the token that Claude Code exports for a session's inbox socket in cross-session messaging.